**Q: Headless Claude Code run hit the dangerous-rm permission prompt. Any way to recover?**

Yes, the prompt tells you what to fix. Claude Code 2.1.277 (September 18, 2026) improved the dangerous-rm permission prompt, which appears when an `rm` command is flagged. It now names the flagged `rm` command and suggests a `${VAR:?}` guard, so that headless (`-p`) runs can recover.

The guard is shell syntax that fails with an error when the variable is unset or empty. Applied to a variable of your own, it looks like this:

```bash
rm -r "${BUILD_DIR:?}/output"
```

Find the command named in the prompt and add the guard to the variable it uses.